A public library wants a book-recommendation kiosk, and the volunteer building it in C# copies a project file from a friend's old hobby app. That file references `Anthropic` at a 3.X version, so she assumes she has Anthropic's own client for the Claude API.

The package name is right, but the version points to different software. Anthropic's official C# SDK is the NuGet package `Anthropic` at version 10 or later. Versions 3.X and below under that name were the community-built tryAGI SDK, which has since moved to `tryAGI.Anthropic`.

For the kiosk, she should drop the inherited reference and install the package from NuGet:

```bash
dotnet add package Anthropic
```

Afterward, the version number in the project file is the thing to check: 10 or higher means the kiosk is using the official SDK.